One short module each weekday, kept up for about eight weeks, is enough to get through Claude Academy's 40-lesson program for life scientists. No lesson runs longer than 7 minutes, and the shortest take 2. The majority involve doing a practical exercise in Claude. This is the pace and format of AI Fluency for Scientists, a beta course.